An enterprise architect has rolled out an AI assistant, but employees say it can't see the records and documents they work with. World Wide Technology (WWT) treated this as half of its Claude rollout, since a tool that can't reach company data can't do much of the company's work. Anthropic's case study describes WWT's setup. Structured data comes in through endpoints, and unstructured data comes in through a dedicated platform. Both feed MCP servers, the layer through which Claude reaches company data, and those servers sit behind gateways that control who can see what. The arrangement fits one of WWT's reasons for choosing Claude, which was to govern access to company data in one place.